**I'm new to the Claude API. My cost report stopped at 20 rows, so I tried `page=2`. Is that how paging works?**

No, `page` isn't a page number. On Get Cost By Dimension (`GET /v1/organizations/analytics/cost`), it takes an opaque cursor, meaning a string that you copy without interpreting it. Read the `next_page` field from the previous response and pass that value as the `page` query parameter:

```
GET /v1/organizations/analytics/cost?starting_at=2026-09-01T00:00:00Z&group_by[]=model&page=<next_page value>
anthropic-beta: analytics-usage-cost-2026-08-24
```

You saw 20 rows because `limit` defaults to 20; it can go up to 1000. The endpoint is in beta and needs that header, plus an API key with the `read:analytics` scope or an Admin API key. It's unavailable to organizations with HIPAA readiness enabled.